# Reading a missing-scope message from the Claude Compliance API

A 403 `permission_error` about scopes from Anthropic's Compliance API usually contains its own diagnosis. A scope is a permission carried by an API key. `Got:` lists the scopes on the key, `Needed one of:` lists the scopes a read endpoint accepts, and `Needed:` names the scope a delete endpoint requires. Three specimens follow.

```text
Missing required scopes. Got: ['read:compliance_activities'] Needed one of: ['read:compliance_user_data', 'read:org_audit']
```

This text comes from a read of chats, messages, files, artifacts, projects, sessions, organization users, user preferences or group members. Either listed scope opens those endpoints. Look at the key's prefix next. A Console Admin API key (`sk-ant-admin01-...`) made on the Admin keys page of the Claude Console is unable to hold `read:compliance_user_data`. The remedy is a Compliance Access Key (`sk-ant-api01-...`) from claude.ai with that scope selected. When the Activity Feed is all the integration wants, the Admin key belongs on `GET /v1/compliance/activities`.

```text
Missing required scopes. Got: ['read:compliance_org_settings'] Needed one of: ['read:compliance_org_data', 'read:org_audit']
```

The scope under `Got:` sounds right for `GET /v1/compliance/organizations/{organization_id}/settings`, but it has been retired. It authorizes nothing, and key creation no longer offers it. The settings endpoint takes `read:compliance_org_data`, as the other organization endpoints do.

```text
Missing required scopes. Got: ['read:compliance_user_data'] Needed: ['delete:compliance_user_data']
```

Here a reading key attempted a `DELETE` on a chat, file, project or code artifact. Deletion has a scope of its own so that a read-only audit key cannot remove content. A Compliance Access Key's scopes are fixed at creation, so gaining `delete:compliance_user_data` means creating another key.